**Telling MongoDB which index, which vector and which field to search**

A vector search needs to know three things: the index to use, the vector to compare, and where each document stores its own vector. The Claude Cookbook's Python RAG tutorial for Claude and MongoDB (March 2024) names its Atlas index `vector_index`, and the search should refer to the index by that same name. The vector to compare is the embedded user query, and stored vectors live in the `embedding` field. Inside the `$vectorSearch` stage, these three answers go in `index`, `queryVector` and `path` respectively:

```python
{"$vectorSearch": {"index": "vector_index", "queryVector": query_embedding,
                   "path": "embedding", "numCandidates": 150, "limit": 5}}
```